**Design note: calculated columns in Claude for Excel stay live**

*Context.* A planning workbook often keeps its inputs, such as benefit rates, on one tab and uses them elsewhere. A calculated column can hold either static values, which are fixed numbers that someone must update by hand, or formulas, which Excel recomputes from the cells that they reference.

*Behavior.* Claude for Excel, the Claude sidebar available on all paid plans, writes actual Excel formulas when asked for a calculated column. The formulas reference the right cells and can apply conditional logic, meaning that different rules apply to different rows, for instance by job level or by department.

*Consequence.* The new column remains connected to the assumptions. If those assumptions change later, the calculations update automatically.

*Example.* The Claude Academy HR headcount planning tutorial gives this request:

```
Add a column that calculates the fully-loaded cost per employee using the rates on the Assumptions tab.
```

The resulting formulas drew benefit rates from the workbook's Assumptions tab. They also set the bonus percentage by job level: directors at 20%, managers at 15% and individual contributors (ICs) at 10%.

*Review and rollback.* A column like this one encodes business rules, so you may want to see how Claude intends to build it. You can ask Claude to explain its reasoning before it makes changes, and you can always request that it walk through its thinking. When something doesn't look right afterward, Cmd+Z or Ctrl+Z undoes most actions.